**A refused value on a key with no visible list**

A tag value can be refused even though the Claude Admin API returns no value list for its key. One explanation in the project tags beta is that the value is archived on a list that still exists but is no longer returned. Archived entries on that retained list stay refused. This situation arises for a project tag key that was switched to **Any value**.